**Auto-continue when limits reset**

**Auto-continue when limits reset** is a checkbox on the card that reports the token limit in Claude Desktop on 3P. Clearing it prevents Code sessions that the budget stopped from continuing by themselves when the next window starts, a behavior of Claude Desktop 20.10192.0 or later. The choice covers all of that user's Code sessions on the device until the user selects the checkbox again. An administrator can make it start out cleared for everyone by setting `autoContinueAtUsageLimit` to `false` in Claude Code managed settings on users' devices.